**Is there a registration step before listening?**

Tomás is writing an MCP client that watches Slack messages for a community moderation bot. He assumed every kind of listening began with a sign-up call, so he drafted one registration function to run before all three ways of receiving events.

In the MCP Events extension (SEP-3415, created 2026-10-05, status Final), only one delivery mode has such a step. `events/subscribe` is used solely for webhook delivery, because the server has to know which URL to POST events to. Poll delivery (`events/poll`, request/response) and push delivery (`events/stream`, a long-lived request that delivers notifications) need no explicit subscribe call.

Tomás should therefore call `events/subscribe` only on his webhook path. On the push path he opens `events/stream` directly with the event `name`, `arguments` and `cursor`, and on the poll path he calls `events/poll` without subscribing first.